**How do I get my end customer over to the Verification Portal from the Claude API?**

I have a user profile for one of my customers in the Claude API. Is there a call that produces a link I can hand them, or do I have to build that link myself?

**Answer:** The Claude API generates it for you. Call the Create Action URL endpoint:

```
POST /v1/user_profiles/{user_profile_id}/action_urls
```

This endpoint creates a link that sends the user profile's end customer to the Verification Portal. You put the profile's ID in the path and name the action in the request body, for example `{"action": {"type": "enroll_end_user"}}`. The response carries a `url` field holding the link, which you then give to the customer, along with an `expires_at` timestamp for when it stops working.